Explicit file paths are a recommended part of prompts for the Claude API's text editor tool (`str_replace_based_edit_tool`), the tool through which Claude views and edits files. State the path clearly when it is needed, and especially when the work involves multiple files or files in different directories. For example, "Can you check my utils/helpers.py file for any performance issues?" is a better prompt than "Review my helper file".